**Design note: capturing replies from remote Claude Code test runners**

*Context.* Our Claude Code self-hosted environment (public beta, Team and Enterprise plans) runs cloud sessions on a persistent Kubernetes fleet. CI dispatches test sessions with `claude -p "<prompt>" --environment <environment-id>`, available from Claude Code v2.1.224. That command creates the session, prints its ID and a link, and exits, so Claude's reply has to reach the test by another route.

*Problem.* The usual route is a capture Stop hook that writes each turn's final reply to a file for the test driver to read. Our CI job has no filesystem in common with the fleet.

*Decision.* The hook's file write becomes a POST to an endpoint where the driver listens:

```sh
#!/bin/sh
[ -n "${E2E_REPLY_URL:-}" ] || exit 0
sid=$(printf '%s' "${CLAUDE_CODE_REMOTE_SESSION_ID:-}" | sed 's/^cse_/session_/')
[ -n "$sid" ] || exit 0
jq -r '.last_assistant_message // empty' | \
  curl -fsS -X POST --data-binary @- "$E2E_REPLY_URL/$sid" >/dev/null 2>&1
exit 0
```

`E2E_REPLY_URL` is set on the runner and points at an endpoint the driver controls. The `sed` call rewrites the `cse_` prefix to `session_`, which is the form the dispatch command prints, so the driver can match the URL path to the session it created. An empty URL or empty session ID makes the hook a no-op, and every path through it ends in exit status 0.

*Receiver.* The driver side has two duties: accept the POST, and hold the reply until the test requests it. A small HTTP listener inside the CI job can do this, as can an existing webhook receiver.

*Networking.* Since the hook runs on our own infrastructure, reachability from the runners is the endpoint's only network requirement.